**My teardown script creates throwaway Claude Enterprise groups. How does it confirm one is really deleted?**

Read the response of the Admin API delete call. `DELETE /v1/organizations/rbac_groups/{rbac_group_id}` needs an Enterprise Admin API key with the `write:rbac_groups` scope, and on success it returns the group's `id` along with `type: "rbac_group_deleted"`. With the Python SDK:

```python
client = anthropic.Anthropic()

deleted_group = client.beta.organization.rbac_groups.delete(
    "rbac_group_01UvWxYzAbCdEfGhIjKlMn"
)
print(deleted_group.id)
```

Groups your script created have `source_type: "direct"` and can be deleted. A group provisioned by your identity provider (`scim`) cannot, and the request returns 400. People in a deleted group stay in their organizations but lose the permissions of its attached roles, and any group spend limit stops applying to them.